At an architecture firm, Priya's Microsoft Entra tenant already has Conditional Access rules that check the device and apply token protection. She wants the Claude Desktop sign-in to meet those rules on the firm's Windows, macOS and Linux machines.

The broker flow of Claude Desktop on third-party (3P) fits two of the three platforms. Setting `inferenceIdpAuthFlow` (since version 2.7032.0) to `broker` signs users in through Web Account Manager on Windows or Company Portal on macOS, and it can satisfy Conditional Access device and token-protection policies. It does not work on Linux.

The flow needs Microsoft Entra ID, with the issuer in `inferenceIdpOidc` in this form:

```json
{
  "inferenceIdpAuthFlow": "broker",
  "inferenceIdpOidc": {
    "clientId": "<client-id>",
    "issuer": "https://login.microsoftonline.com/{tenant-id}/v2.0"
  }
}
```

Priya also adds the required redirect URIs to the Entra ID application registration.